`create_or_get_label()` is the method in the Accounting Email Listener where the color of the Gmail 'finance' label is defined. The listener is a Python script in the email-agent demo of anthropics/claude-agent-sdk-demos that tags accounting emails with that label. Its default is a green background with white text, and a different color is set by editing the hex value:

```python
'color': {
    'backgroundColor': '#16a765',  # Change hex color
    'textColor': '#ffffff'
}
```